**How to release a new version of an Agent Skill through the Skills API**

An Agent Skill is a folder containing `SKILL.md` plus any bundled files. The Skills API on Claude Platform handles uploading and versioning custom Skills. These steps take a change from edit to production.

1. **Commit the change in Git.** Keep every Skill directory as a tracked folder and open a pull request, so that the edit is reviewed and recorded in history. Sign the commits to ensure provenance.
2. **Try it in development and testing.** These environments should run the latest version of the Skill, because their job is to validate changes before promotion.
3. **Repeat the security review in full.** Every update is treated as a new deployment, however small the diff.
4. **Record a checksum.** Compute it over the Skill as reviewed, and verify it at deployment time.
5. **Run the whole evaluation suite.** A new version is promoted only after the complete suite has been run against it and passes.
6. **Move the production pin.** Production requests should name a specific `version` for each Skill, so promotion means changing that value to the approved version.
7. **Keep the previous version.** It is the fallback. Should the new version fail evaluations in production, revert straight away to the last version known to be good.